**Our project folder has SQL queries, some Go, and a pile of shell scripts mixed in with the docs. Since Claude Cowork is for non-coding work, I figure it can't read those. Right?**

It can read them. Claude Cowork is built for non-coding knowledge work, but Anthropic says it understands code files in "pretty much any programming language." The named examples are Python (`.py`), JavaScript (`.js`), TypeScript (`.ts`), React (`.jsx`, `.tsx`), Java, C/C++, Go, Rust, Ruby, PHP, SQL and shell scripts, and the list isn't exhaustive. All three kinds in your folder appear on it. For writing, debugging and shipping code, Claude Code is the product built for that job.